**How to set up Salesforce in Claude**

Salesforce in Claude is a Claude marketplace plugin for teams that sell to, market to, quote for and serve B2B (business-to-business) buyers and want to do that work inside Claude. Setup is divided between an owner of the Claude organization and the individual users.

**Before starting.** Check the organization's plan. The plugin has reached general availability on Claude Team and Claude Enterprise.

**Step 1: add the Salesforce connector.** An owner of the Claude organization does this, and it comes first.

**Step 2: add the plugin.** With the connector added, the owner then adds Salesforce in Claude. The order is connector, then plugin.

**Step 3: sign in.** This step belongs to the users. Every person who uses the plugin signs in with their own Salesforce account.

**What to expect afterward.** Two conditions on the Salesforce side shape what the plugin can do once setup is finished.

The first is permissions. Everything in the plugin works within a user's existing Salesforce permissions, so the access already defined in Salesforce sets the boundary for work done through Claude.

The second is licensing. The plugin comes with skills, and which of them are available depends on the Salesforce licenses held. If an expected skill is not available, the Salesforce licenses are the thing to check.